**Q: I'm switching laptops. If I copy the application-data directory over and point the Claude Desktop on 3P import wizard at it, I get everything, right?**

You don't. From a folder that you add, the import wizard in Claude Desktop on third-party (3P) brings in just three things: sessions, their output files, and project names. And if the application-data directory is all you copied from the other device, that device's Code sessions aren't imported.

For a fuller move, export your data on the old laptop instead. That is the way to carry over Code sessions, attached files, memory, project files, and your other data from another device.